**`HKLM\SOFTWARE\Policies\Claude` overrides user policy entirely**

`HKLM\SOFTWARE\Policies\Claude` holds machine policy for Claude Desktop on Windows. When machine policy is present, the app ignores `HKCU\SOFTWARE\Policies\Claude` completely, with no merging of the two hives. Presence means any `REG_SZ`, `REG_EXPAND_SZ`, or `REG_DWORD` value directly under the HKLM key. An empty string counts, and so does the key's unnamed default value when it is set.